**`ZoomVideoSDKInitParams` in the Zoom plugin's Linux example**

`ZoomVideoSDKInitParams` is the structure passed to `initialize()` in the Zoom Video SDK for Linux. The Zoom plugin's example sets `domain` to `"https://zoom.us"`, turns on `enableLog`, and supplies a `logFilePrefix`. It gives the three raw data memory mode fields, for video, share and audio, the same value: `ZoomVideoSDKRawDataMemoryModeHeap`.

```cpp
ZoomVideoSDKInitParams init_params;
init_params.domain = "https://zoom.us";
init_params.enableLog = true;
init_params.logFilePrefix = "bot";
init_params.videoRawDataMemoryMode = ZoomVideoSDKRawDataMemoryModeHeap;
init_params.shareRawDataMemoryMode = ZoomVideoSDKRawDataMemoryModeHeap;
init_params.audioRawDataMemoryMode = ZoomVideoSDKRawDataMemoryModeHeap;
```